**Q: My understanding is that the Zoom Video SDK for Linux is a C++ library you can run a headless bot on. Have I got that right?**

That matches how the `video-sdk/linux` skill describes it. The skill belongs to the Zoom plugin in the partner-built folder of Anthropic's knowledge-work-plugins repository, and it calls the Zoom Video SDK for Linux a C++ library. Headless video conferencing bots are the first use it names. The skill says the SDK also enables raw media capture and injection, cloud recording, live streaming and real-time transcription.